# Glossary: tool runner terms across the Java, PHP, Ruby and Rust SDKs

**Tool runner.** A beta helper in Anthropic's SDKs for the Claude API. It runs a tool when Claude requests one, handles the request/response cycle and keeps conversation state.

**Manual loop.** The alternative in which the application handles tool calls, tool results and conversation management itself. Rust developers write it, since the Rust SDK ships without a tool runner.

**`BetaRunnableTool` (Java).** A type in `com.anthropic.helpers`, created through a static factory that pairs an input class with a function:

```java
BetaRunnableTool.of(
    CalculateSum.class,
    input -> BetaToolResultBlockParam.Content.ofString(
        String.valueOf(input.a + input.b)));
```

**`BetaRunnableTool` (PHP).** A class with the same name in `Anthropic\Lib\Tools`. It is instantiated with a constructor, `new BetaRunnableTool(definition: [...], run: ...)`, which joins a schema definition to a closure.

**`Anthropic::BaseTool` (Ruby).** The class that a Ruby tool inherits from, used where Java and PHP use `BetaRunnableTool`.

**Tool name.** The identifier in a tool definition, such as `calculate_sum`. PHP code states it outright with `'name' => 'calculate_sum'` inside `definition`. The Java SDK computes it by converting the input class name to snake case, so a class called `CalculateSum` yields `calculate_sum`.

**Tool input.** The arguments that Claude supplies, delivered in a form that suits each language:

| SDK | Form | Reading field `a` |
|---|---|---|
| Java | Instance of the input class | `input.a` |
| PHP | Associative array | `$input['a']` |
| Ruby | Object with field accessors | `input.a` |